Node.js 18.x, a compatible LTS version, is what a dev container receives when Node.js is auto-installed during setup of the Claude Code CLI. The distributions on which this works are Debian/Ubuntu, Alpine, Fedora, RHEL and CentOS, and the attempt is only best-effort. The component that makes the attempt is the `claude-code` Dev Container Feature, maintained in the GitHub repository anthropics/devcontainer-features.